`ToParam`, called on a response message in the Anthropic Go SDK, yields a value that fits in the `[]anthropic.MessageParam` history of a multi-turn conversation. After appending it, the program appends the next user message and calls `client.Messages.New` with the complete slice, earlier turns included.

```go
messages = append(messages, message.ToParam())
messages = append(messages, anthropic.NewUserMessage(
	anthropic.NewTextBlock("My full name is John Doe"),
))

message, err = client.Messages.New(context.TODO(), anthropic.MessageNewParams{
	Model:     anthropic.ModelClaudeOpus5_6,
	Messages:  messages,
	MaxTokens: 1024,
})
if err != nil {
	panic(err)
}
```